**Telling Amazon Bedrock which memory store to delete**

A deletion request must identify its target, and the Claude API's beta Delete a Memory Store endpoint on Amazon Bedrock reads that target from the URL path. The caller places the store's ID, a string starting with `memstore_`, after `/anthropic/v1/memory_stores/`. That slot is the path parameter called `memory_store_id`, and the endpoint has no other path parameters. Because deleting a store can't be undone, a wrong `memstore_...` value can remove a store that was meant to be kept.